Requests such as "what might [professor] ask on", "prep for class tomorrow" and "cold call [case]" signal that a law student wants to get ready for in-class questioning, and so does simply pointing at the assigned reading. These are the cues listed for `/law-student:cold-call-prep`, a skill in the Law Student plugin in Anthropic's GitHub repository anthropics/claude-for-legal. The student supplies the material in any of three forms: the name of the case, the case text pasted in, or a path to the reading.